By Friday, an account director named Felipe needs one page on every at-risk customer. The statuses are on a login-protected dashboard with no connector, the history is in Drive, and the chatter is in Slack.

One delegation in Claude Cowork can draw on all three, with Claude in Chrome handling the dashboard in the browser. After signing in to the dashboard himself, which Claude can't do for him, Felipe writes:

"Open the customer health dashboard in Chrome, pull every account showing yellow or red, and for each one, pull the past 30 days of activity from the customer's folder in Drive and recent threads in #customer-success in Slack. Build a one-page summary I can review before my Friday call."

Claude gets the accounts through Claude in Chrome, adds context from Drive and Slack, and builds the summary in his folder.